**Q: My understanding is that I can describe a TRES Finance ledger view in everyday words and Claude is supposed to use a skill for it instead of improvising a URL. True?**

True. The tres-ledger-link skill in the TRES Finance plugin for Claude Code is meant for general, ad-hoc filtered views that the user describes in plain English, such as last month's Ethereum SPAM transactions. It instructs Claude never to hand-craft a ledger URL outside the skill, and to use it whenever the user asks for a ledger, dashboard or filter link. One limit applies: the skill covers the Transactions tab only, not Accounting, Roll Forward, Pivot Tables, Cost Basis or Trial Balances.